A mail password ending in a backslash can't be used with self-hosted Claude Managed Agents on Docker Compose, and neither can one with a backslash right in front of a single quote. A single quote on its own is acceptable once you type it as `\'`. Wrap the whole value in single quotes and add it to `.env`, assigned to the variable `CMA_MAIL__PASSWORD`:

```text
CMA_MAIL__PASSWORD='your-password'
```